One object refuses to disappear from the cluster of an esports tournament organizer. The developer had corrected the error behind a failed Argo CD setup sync of a Claude Enterprise MCP tunnel and then ran the cleanup:

```bash
kubectl delete job,sa,role,rolebinding,netpol -n mcp-tunnel \
  --field-selector metadata.name=mcp-tunnel-setup
```

With Argo CD, an object that stays after this command needs its `argocd.argoproj.io/hook-finalizer` finalizer removed. The developer opens the object with `kubectl edit`, which is one way to do it, and takes that finalizer out.

With the leftovers gone, the developer starts a new sync. If it fails immediately and shows the same message as the first sync, the fix is to sync once more.